**Q: Three things before we commit to custom skills for Claude. Can we undo a bad edit? Is it one skill per task? And do our skills end up visible to other companies?**

You can undo changes. Custom skills, the expertise packages an organization builds to teach Claude its workflows, come with version control, so you can track changes and roll back if an update causes trouble.

You aren't held to one skill per task either. Custom skills are composable, which means multiple skills can be combined for a complex task. A financial analysis skill and a brand guidelines skill could both contribute to one piece of work, for example.

On visibility, the custom skills you create remain private to your organization.